# One alert for approvals, another for idle sessions

Suppose you want a different signal when Claude Code is waiting for permission than when it has finished and sat idle. Give each case its own entry in the `Notification` hook list, matched on notification type. Neither type fires instantly: `permission_prompt` waits about six seconds, and `idle_prompt` fires about 60 seconds after Claude finishes responding in a terminal or background session, provided you haven't typed since and no background agent is still running.

```json
{"hooks": {"Notification": [
  {"matcher": "permission_prompt",
   "hooks": [{"type": "command", "command": "/path/to/permission-alert.sh"}]},
  {"matcher": "idle_prompt",
   "hooks": [{"type": "command", "command": "/path/to/idle-notification.sh"}]}
]}}
```